Oleg needs the exact identifier of a database lookup tool that arrived with a Claude Code plugin. He guesses `mcp__database-tools__query`, built from the server and tool names alone, and nothing matches it.

Tools from a plugin-bundled MCP (Model Context Protocol) server carry the plugin name as well as the server key in their callable name:

```
mcp__plugin_<plugin-name>_<server-name>__<tool-name>
```

Any character outside `A-Z`, `a-z`, `0-9`, `_` and `-` is replaced with `_`, so hyphens survive but a dot or a space would become an underscore. Oleg's tool is `query`, its server is `database-tools`, and the plugin is `my-plugin`, which gives:

```
mcp__plugin_my-plugin_database-tools__query
```

A single underscore separates `plugin`, the plugin name and the server name. Double underscores follow `mcp` and precede the tool name.